Dispatchers at a courier company leave notes for the next shift, and the routing agent, built on Claude Opus 5.6, receives each note as a `role: "system"` message after its tool results in the Messages API. Sometimes the agent plans on as though the note never arrived.

Claude Opus 5.6 might ignore such text, for instance a handoff note or a decision, when no line introduces it. The remedy is an opening sentence chosen by origin. Text that comes from the application starts with "This app received the following while you were working." Words typed by the end user start with "The user sent the following message while you were working."

The shift note reaches the agent through the application, so it takes the first opener:

```json
{
  "role": "system",
  "content": "This app received the following while you were working. Handoff note: van 3 is out of service today."
}
```